**Q: I saw Brainlabs mentioned as a Claude Cowork customer, but I've never heard of them. What sort of company are they, and how big?**

Brainlabs is a media agency. It runs media and advertising campaigns for mid-sized and enterprise clients across industries, and it has offices across the US, UK, LATAM and APAC. Anthropic's customer case study on Brainlabs puts its staff at roughly 1,000 people, made up of strategists, media planners, data scientists and creative leads. An agency of that size produces a steady cadence of campaign work with dozens of recurring workflows, which is the work Brainlabs set out to hand off when it rolled out Claude Cowork to its full workforce.